**Listing Claude models programmatically**

*I maintain a hand-written list of Claude models for our internal dashboard. Can the Claude API tell me what's available so I can stop editing it?*

Yes. The Models API, part of the Claude API, lists the available Claude models along with their details. It is a GET request:

```
GET /v1/models
```

Send it to the base address `https://api.anthropic.com`, giving the full URL `https://api.anthropic.com/v1/models`. Your dashboard can call the Models API and show the models and details that come back, which replaces the list you have been keeping up by hand.